**Q: I assume Spotify planned its AI prototyping infrastructure first and then rolled it out to staff. Did it happen in that order?**

It went the other way, as Niklas Gustavsson described it. The Spotify Chief Architect and VP of Engineering told Boris Cherny in an Office Hours interview that employees, including non-engineers, worked out that Claude and similar tools could implement their ideas and started trying this in Spotify's real apps. Those apps are "pretty complex beasts of code," he said, yet people began seeing signs that they could do it. Spotify then started building infrastructure to make the process simple, a few months before the interview. The result he reported was "a very simple way to get going and build an end-to-end prototype in our mobile apps and our backend."